**Where to check the Zoom Contact Center iOS SDK's API**

A developer who wants a primary reference for the API of the Zoom Contact Center iOS SDK can look inside the iOS SDK zip itself. According to the iOS reference map in the contact-center skill of the Zoom plugin, which is partner-built and hosted in Anthropic's knowledge-work-plugins repository, the zip contains the SDK's headers, and these serve as a primary reference. The header that the map mentions by name is `ZoomCCInterface.h`.

```
ZoomCCInterface.h
```